# Troubleshooting: no room for a new CA on a Claude Enterprise MCP tunnel

**Symptom.** You are preparing to replace the tunnel's certificate authority (CA) and **Certificates** lists two that aren't revoked, or setup stopped at the certificate limit partway through a replacement.

**Cause.** A tunnel holds at most two CAs. An expired certificate still counts until it is revoked. Room for one more CA is a prerequisite of every replacement procedure, alongside a terminal with OpenSSL 3 and access to each install, an Owner, and, for `helm upgrade`, the recorded chart version and digest or a recovered digest.

**Diagnosis.** An Owner or Primary Owner opens the tunnel from **Organization settings > Tunnels** in claude.ai. Take the first case that matches:

1. A replacement is partway done and setup did not stop at the limit. Make no room, and continue with the old fingerprint from your records.
2. Two clusters or two first hosts each use one of the CAs. Remove one install.
3. Anything else. Revoke an unused certificate.

**Fix for case 2.** Pick the install whose CA has expired or will expire first. Remove any hosts that you added to it, then remove the install. If the remaining CA needs no replacement, add the install again and you are finished. If it does need replacing, wait until the procedure's last step is done, since the re-added install's new CA would occupy the room that the procedure needs. Never reuse a revoked CA when adding it back.

**If setup already stopped at the limit.** Don't begin the procedure again. Free the room, then resume at the **Run setup** step, using the old fingerprint that you recorded.